No request reaches the AI security server for some covered claude.ai uploads, because the file is too big for a file frame to be sent. What happens next depends on configuration. By default Anthropic refuses the file, but in shadow mode, outside the rollout percentage, or under **Allow with no check**, the file passes with nobody having checked it. The threshold that triggers this is the organization's size limit for file checks, the Inference hooks beta for Claude Enterprise.